Over 100 security and compliance partner integrations is the count that Anthropic gave in an update to its article "Claude now works with more security and compliance tools". The figure is up from the 28 integrations that the article, dated May 21, 2026, originally introduced. According to the update, the Help Center holds the complete list of these Claude partner integrations.